A platform engineer named Deepak set up a rule so that he signs off on each script Claude writes before it runs. He expected one approval per script, yet further permission questions keep appearing for single commands inside it, and for commands from an older script that hasn't finished.

Deepak is using Code Mode in Claude Code, an experimental feature that is off by default, in which Claude writes JavaScript to make its tool calls. In auto mode, where a classifier reviews the code, approving code yourself can bring per-call prompts. Repeated classifier blocks are one trigger. Another is approving the code because of an `ask` rule or a `PreToolUse` hook on `REPL`. In either case, Claude Code can ask about tool calls in the approved code and in earlier code that is still running. Deepak's single approval therefore doesn't guarantee that the calls inside proceed without questions.